# Worked example: reading three failed Claude API requests

An operator's log shows three failures from a service that calls the Claude API. Each is diagnosed from its status, error type and message.

**Entry 1: 404, `not_found_error`, message starting with `model: claude-opus-5-6`.** The operator first concludes that the ID must be wrong, but `claude-opus-5-6` is a valid alias. The response is identical for a nonexistent model and for one that the organization cannot use, because the API does not disclose a model's existence to callers who lack access. The absence of a 403 is expected, since an unavailable model normally surfaces as a 404. Calling `GET /v1/models` shows which models this organization can use, so that is the next step. In general, a 404 points to one of four things: a mistyped ID, a retired ID, a model unavailable to the organization, or an invalid endpoint.

**Entry 2: 400, `invalid_request_error`, with this message.**

```
Unexpected value(s) `<value>` for the `anthropic-beta` header.
```

A beta that the organization is not enabled for is reported as a 400 rather than a 403. The same message appears when the beta value does not exist, so both spelling and enablement need checking.

**Entry 3: 403, `permission_error`, with this message.**

```
Access to this model requires an access grant your request does not have.
```

This is the rare case in which the API's access check let the request through and the model server then refused it. The exact wording distinguishes it from other 403 responses.